**Review checklist for a draft S&P Global equity research tear sheet**

The README for S&P Global's partner-built plugin in the anthropics/financial-services repository says its skills are provided as-is and that LLM-generated output should always be verified. A reviewer can check a draft from the tear-sheet skill's equity research template against these rules from the skill.

- **Financial Summary layout.** It is a single dense table spanning three years in $M, and its column headings are real fiscal year labels. All nine rows are present: Revenue, Revenue Growth %, Gross Margin %, EBITDA, EBITDA Margin %, Net Income, EPS (Diluted), Free Cash Flow, Net Debt.
- **Origin of the percentages.** Growth rates and margins are derived metrics. The skill has them calculated from the raw data, with no separate queries for them, so each one should reconcile with the raw values retrieved.
- **Bolding.** Metrics with a notable inflection appear in bold. Growth that turns positive qualifies, as does margin expansion or compression.
- **Key Operating Metrics, if present.** The block lists two or three KPIs suited to the company's sector when the data offers them; subscriber count, same-store sales and NIM (net interest margin) are the skill's examples. Where nothing sector-specific exists, it shows ROE (return on equity) and ROIC (return on invested capital), computed from financials that were already retrieved. Its absence is acceptable on a crowded page, since the block is optional.
- **Voice of the earnings bullets.** Commentary in Recent Earnings Highlights is credited to management through wording like "Management highlighted…" or "CFO noted…". Declarative claims should be rewritten that way so the text reads as an earnings recap and not as a press release summary.